Players of a mobile puzzle game complain that the leaderboard takes too long to load. The game's developer traces the delay to a single lookup against a MongoDB Atlas collection and asks Claude, "Why is this query slow?"

That wording matches an example trigger for `mongodb-query-optimizer`, a skill in the MongoDB Atlas (Managed MCP) plugin in the Claude marketplace. The skill helps with MongoDB query optimization and indexing. Its description sets a limit: use it only when the user asks for optimization or performance. The example questions it lists include "How do I optimize this query?", "How do I index this?", and "Why is this query slow?"

The leaderboard problem qualifies because the developer is asking about performance. Had she asked only for a new query to be written, with no mention of speed or indexing, the skill's stated condition would not be met.